**One-liner to stop the "let's start a fresh session" offers?**

*The platform team's agent runner shows Claude Fable 5 a remaining-context number, and that's staying.*

Add this reassurance to the prompt:

```text
You have ample context remaining. Do not stop, summarize, or suggest a new session on account of context limits. Continue the work.
```

It targets an occasional habit of Claude Fable 5 in very long sessions: suggesting a new session, offering to summarize and hand off, or trimming its work. A remaining-token countdown shown to the model is what most often sets this off. The reassurance helps when the runner must display a context-budget count, which is your case. If that constraint ever lifts, the first recommendation is to avoid showing the explicit number.